**Why tres-report-create filters by `name`**

The `tres-report-create` skill, part of the TRES Finance plugin for Claude Code, tells Claude to find a report by filtering the `report` query on `name` and not on `exportFormat`. Its reason is letter case. A trigger sends the format in UPPER_CASE, such as `ROLLUP_BREAKDOWN`, but the value stored on the report row is lowercase, such as `rollup_breakdown`. An exact filter on the triggered value therefore matches nothing.